Bracket syntax, `obj[:prop]`, reads any field on a response object in the Anthropic Ruby SDK, including undocumented properties. It is available because all parameter and response objects inherit from `Anthropic::Internal::Type::BaseModel`, which gives access to unknown fields as well as known ones. Pass the property name as a symbol.

```ruby
anthropic = Anthropic::Client.new
message = anthropic.messages.create(
  max_tokens: 1024,
  messages: [{role: "user", content: "Hello, Claude"}],
  model: :"claude-opus-5-6"
)

puts(message[:my_undocumented_property])
```